General patterns and trends are kept, and private or sensitive details are left out: that is how information is handled when Anthropic does research or studies aggregate product usage with its privacy-preserving analysis system. The anonymizing and the aggregating both happen automatically inside that system, which is called Clio. Safety-focused Clio runs come from a separate version, and their results can be tied to individual accounts.